A contractor deletes an apology from a drafted reply and would rather not delete it again tomorrow.

The inbox-manager skill in Anthropic's Small Business plugin tells Claude that every edit is data. When the owner changes a draft, Claude asks what the change was about if it is not obvious, then appends it to the shared voice profile, the record of the owner's voice that Claude reads before drafting. The point of a shared profile is that a correction made once is never needed twice. The reply-drafting reference shows a sample entry:

```
Updated: 2026-08-02 — cut "Sorry for the slow reply" from routine answers.
         Ray: "I wasn't slow, don't say I was."
```

According to the reference, this skill produces more owner edits than any other in the plugin.